Decades of typed-up birdwatching logs are waiting to become database rows. The volunteer running the project reuses code from the club's live app, which catches schema compilation failures, sleeps and resends. He plans to submit the logs to the Claude API as a batch and wonders how to attach that loop.

He doesn't need it for these failures. With structured outputs, the API compiles a request's JSON output schema before Claude runs. A direct request can fail there with a 429 `rate_limit_error` (code `schema_compilation_rate_limit_exceeded`, the organization's compile time is used up) or a 529 `overloaded_error` (the API is busy compiling schemas), and the caller has to try again later. Inside a batch, the API performs those retries itself. They have an end point: the API stops retrying when the batch expires, so he should check afterward for logs that never produced a row.